Labels from a florist's ticket sorter look slightly different from one message to the next, and borderline messages are filed unevenly. The prompt contains instructions but no sample answers.

Few-shot prompting fits here. It means placing a few example requests in the prompt, each followed by its expected output. In a ticket classification prompt for the Claude API, the examples show Claude how the output should be formatted, which improves accuracy and consistency. Anthropic's example routing prompt pairs each sample request with its summary and intent. A florist's version could read:

```
<example 2>
Example 2 Input:
<request>The roses arrived wilted. Can I get my money back?</request>

Example 2 Output:
<summary>The user requests a refund for wilted flowers.</summary>
<intent>Refund/Exchange</intent>
</example 2>
```

Several such pairs go into the prompt after the list of valid intents.